# Troubleshooting `ant` CLI input and output

These entries cover behavior of Anthropic's `ant` command-line tool that depends on the installed version.

**A list command opens an interactive view.**
Version 1.3.0 (2026-04-23) changed the default for retrieve and list commands to the interactive explore format. The condition is a connection to a TTY (a terminal). Seeing the explore format in a terminal session after an upgrade from 1.2.0 or earlier is the result of that change.

**A plain string is needed, not JSON.**
Add `--raw-output`, or its short form `-r`. The option prints raw (non-JSON) strings. It was introduced in 1.3.0, so older versions predate it.

**Input read from a file arrives without a filename or content type.**
Check the version. The CLI began sending the filename and content type for input read from files in 1.3.0, the same release that added support for the Memory public beta in Managed Agents (CMA).

**Path or query parameters piped over stdin are not picked up.**
Support for passing path and query parameters over standard input was added in 1.5.0 (2026-05-04). Versions 1.0.0 through 1.4.0 came before it.

**A request needs to name a workspace.**
Version 1.13.0 (2026-06-30) added `--workspace-id`, a global flag that sets the `anthropic-workspace-id` header. A version older than 1.13.0 predates the flag.

| Need | First release |
|---|---|
| `--raw-output` / `-r` | 1.3.0 |
| Filename and content type from files | 1.3.0 |
| Path and query parameters over stdin | 1.5.0 |
| `--workspace-id` | 1.13.0 |